A biostatistician has checked the numbers in the long draft of a trial forecast. He now asks whether the shortening step is allowed to look something up, round an estimate or swap a reference.

The condense_part prompt of the Clinical Trial Forecast skill, published in Anthropic's repository anthropics/life-sciences, forbids all three. It tells the condensing agent:

```
You have NO tools and must not add facts or change any number, parameter name, citation or figure reference you keep.
```

The agent therefore works without tools, from what the prompt gives it. It may remove material to reach the word ceiling, but it may not add a fact. Whatever number, parameter name, citation or figure reference survives the cut has to stay as it was in the input. The rule covers kept items, so deleting a weightless table row is allowed while altering a kept value is not.